"Building Long-Running Agents for Finance with Rogo and Claude", a webinar from Anthropic and Rogo, includes a part on how to build a long-running, event-based agent, meaning one that runs in the background and wakes up when something happens. The build topics it lists are triggers, keeping state across sessions, tools and computer use, and where a person checks in.